Hikers request a detailed trail guide from an outdoor app, then walk out of signal range for three days. The phone drives each step, so a guide that Claude left unfinished waits until the hiker reconnects, and by then the continuation fails.

The app relies on Resumable Messages, a beta feature enabled with the `resumption-2026-10-08` header, where a stopped response can return a resumption token for continuing the turn. That token is valid for 24 hours, and the clock starts at the response that returned it. Three days offline is far too long. The developer should move the continuation to the app's server, which can send the resuming request soon after the stop and keep the finished guide until the phone returns.

One kind of token allows much less time: an `available_on_other_model` token expires after 5 minutes.